It is six o'clock, and the agent translating a board-game rulebook is only halfway done. Its developer has the run attached to her terminal with `ant beta:sessions connect <session-id>`, the `ant` CLI command that follows a Claude Managed Agents session live. She hesitates to press Ctrl+C for fear of killing the work.

In this view Ctrl+C only detaches the terminal, and Ctrl+D does the same when the input line is empty. The session keeps running without her. The next morning she runs the same command with the same session ID, and reconnecting reloads the full history, including whatever happened while she was away. If the session is `terminated` or archived by then, the view is read-only.

Detaching is therefore not a way to halt the agent. The key for that is Esc, which interrupts the running agent by sending `user.interrupt`.